Elena is rolling Claude out at an architecture firm that already has a written rule for how long working content is kept and an analyst, Dev, who reviews security logs every week. She wonders whether Claude needs a separate oversight process.

Her firm fits the default visibility choice for Claude Enterprise, which applies when a company has a data-governance policy for this class of content and a security or compliance review that a named reviewer already runs. It has two parts. First, set the retention window, meaning how long conversation content is kept, to whatever the policy already says. Second, have the Primary Owner turn on the Compliance API, the record of conversation content and audit log events, and route it to the existing review. Dev then reads Claude as one more source. The Compliance API is generally available on Enterprise plans, excluding Public Sector organizations.